# Troubleshooting: requests that fail or misbehave after moving to `computer_toolset_20260801`

These entries cover Claude API integrations that have switched from an earlier computer use tool version, such as `computer_20251124`, to the `computer_toolset_20260801` toolset. The toolset is a single `tools` entry that gives Claude 17 desktop actions, called member tools.

**Symptom: the request returns `invalid_request_error`.** Check the entry for parameters carried over from the older definition. Any one of these five causes the error:

| Leftover parameter | Why the toolset refuses it |
| --- | --- |
| `name` | The toolset version fixes the member names. |
| `display_width_px`, `display_height_px`, `display_number` | Coordinates always use the pixel space of the screenshots you return. |
| `enable_zoom` | Zoom is a member tool, controlled through `configs`. |

Delete them. The entry accepts `type`, which is required, and optionally `configs`, `cache_control` and `allowed_callers`. If `allowed_callers` is present, confirm that it is `["direct"]`, the only value allowed. The smallest valid entry is:

```json
{ "type": "computer_toolset_20260801" }
```

**Symptom: the entry is clean, but the request also declares the old tool.** A `computer_toolset_20260801` entry can't share a request with a `computer_20251124` entry. The same restriction covers any other tool named `computer`, so look through your custom tool definitions too, and remove or rename the one that collides.

**Symptom: Claude returns several actions in a turn, and the agent loop handles only one.** The toolset often produces multiple `tool_use` blocks per turn. When the loop can execute just one action for each round trip, set `disable_parallel_tool_use` to `true` inside `tool_choice`. Each turn then contains at most one member `tool_use` block.